**Lead-plus-helpers setup on Claude Opus 5.5. Research tasks. Numbers with and without the clock?**

On DRACO, a 100-task deep-research benchmark scored 0 to 100, the team at `medium` effort was fast before any change. It took about half the single agent's time on the typical task and scored 3.3 points lower (95% interval 2.1 to 4.6 lower). Adding the two time changes, a sentence saying time matters and an elapsed-time clock like `[elapsed 252s]`, cut the team's typical-task time a further 17% and its cost 20%. The score fell 1.6 points (95% interval 0.3 to 2.8 lower). One caution: the lead started a helper in only 5 of 300 DRACO attempts without the changes, so these figures mostly reflect the lead agent working alone.